Version 2.0.0 is the minimum `anthropic` package release that the Sentry triage Managed Agents quickstart requires. A reader who wants the project's mental model, its gotchas, a setup checklist or debugging notes finds them in `skill.md`. Cleaning up afterwards involves three actions: archiving everything, clearing the deployment ID out of `.env`, and deleting `claude-lock.json`. All three are performed by `teardown.py`.